# Three model requests, two API requests

A trace of the Anthropic SDK's Messages tool runner can show more model requests than API requests. In one example, the first API request holds two model requests because the Claude API ran a web search between them. The second of those asked for the custom `get_weather` tool, which ended the request. The tool runner ran `get_weather` and sent the result in another request, where a third model request gave the final answer. The counts come from the span names: two `anthropic.messages.create` server spans, one `anthropic.tool_use web_search`, and three `anthropic.model_request` spans.